**The Compliance API returned an inclusion proof with a 200. Does that mean my Access Transparency event is verified?**

No. A successful response gives you the material, and the checking is still yours to do. The proof from Anthropic's transparency log (beta) has a `hashes` array: base64 sibling hashes that make up the audit path through the Merkle tree, listed from the leaf up to the root. Check that path against the event bytes you fetched from the Activity Feed.

The reference point is the `checkpoint` field of the same response. It holds the latest signed checkpoint, which carries the tree size and root hash, and it is the one this proof verifies against. The checkpoint's own signature also needs checking, and a checkpoint that fails that check is a verification failure.